**Keep-tail compaction and surviving thinking blocks**

Keep-tail compaction summarizes a conversation's older turns and places the last few turns, word for word, after the summary. It is a kind of on-demand compaction, the Messages API feature in which Claude writes a summary when the application asks. Thinking blocks in the turns you keep after on-demand compaction can remain valid, but only on models with preserved thinking and only under stated conditions.